Passing a password-like string between deployment scripts bothers the engineer behind a weather-alert writing service. She wants the service to prove its identity to Okta, and from there to the Claude API, without the two sides holding the same secret.

Workload Identity Federation (WIF) lets the service exchange an Okta-issued JWT for a short-lived Anthropic access token, and the Okta service app's client authentication setting decides how the service signs in to Okta. For a keyless setup, she selects **Public key / Private key**, known as `private_key_jwt`, and registers the workload's public JWK on the app. The service then sends Okta a `client_assertion` JWT signed with the app's private key, and no shared secret is stored.

A client secret is the alternative, suitable only if her environment can store one securely. Either choice should follow her company's guidance and security practices.